Git 2.38 is the oldest Git version allowed in a custom sandbox image for a self-hosted Claude Managed Agents server. Every such image also carries `curl`, `jq`, and ripgrep, the program that the worker's `grep` tool searches with. Kubernetes adds one more package: an `nc` that supports `-z`, `-w`, and IPv6, because the sandbox's startup checks use it.